Tomás is a contractor building an integration inside a logistics firm's Claude organization. His shipment-tracking server passed review, and he has been told to make it live today, but the page he is looking at has no button for that.

He is trying to list an approved connector, a remote MCP server, in Anthropic's Connectors Directory. That is done by selecting **Publish** on the connector's page in the developer portal at claude.ai/directory/manage. An author who doesn't see **Publish** should ask an organization Owner, or anyone with the **Directory** permission, to publish it. So Tomás messages the firm's Owner and asks her to open the connector's page and publish it.

They should check one more condition: a listing that uses an option under **Users connect to different URLs** can't be published until it carries the **Verified** label.